Taskaid is a plugin listed in the Claude marketplace. It is made by Satria Technologies Private Limited, and its listing carries the "Anthropic verified" label. The listing describes Taskaid as "Task management between you and your agents," where "you" is the person using the plugin. According to that description, Taskaid keeps work, context and next steps connected across conversations and across assistants.